**How can I see what a Topaz upscale will cost in QuickDesign before I run it, and where do I get the model's current details?**

The QuickDesign skill gives three CLI commands for checking `topaz-video-upscale`, the Topaz video upscaling model:

```bash
quickdesign cost topaz-video-upscale -d 24 -r 4k
quickdesign cost topaz-video-upscale -d 24 -r 4k --fps60
quickdesign video models | jq '.data[] | select(.slug=="topaz-video-upscale")'
```

The first prices a 4K upscale at a duration of 24, and the second prices the same job with the 60fps option, which doubles the cost. The third lists QuickDesign's video models and uses `jq` to filter the JSON output down to the live entry whose slug is `topaz-video-upscale`.